Support tickets for a karaoke party planner all say "it didn't work," so its developer wants the iPhone app to tell apart a rejected credential, a slow request and anything else Claude's API refuses.

Claude for Foundation Models, the beta Swift package that serves Claude through Apple's Foundation Models framework on iOS, macOS, visionOS and watchOS 27 (beta), reports these in different ways. Failed authentication is `ClaudeError.missingCredential`. An app that uses App Attest, Apple's service for proving an installation is a genuine build, gets `ClaudeError.attestationFailed` instead. A request that outlasts the configured timeout becomes `LanguageModelError.timeout`.

Remaining API errors, such as an invalid request or a permission error, have no public type to pattern-match. The developer catches them with a general `catch` and reads `error.localizedDescription`, which carries the API's error message.